**The project knowledge base and context between chats in Claude**

The project knowledge base is what carries information across the separate chats of a Claude project. Context from one chat is not shared with other chats in the same project unless that information is added to the knowledge base. Placing two conversations in one project therefore does not by itself make the context of the first available in the second.